Working out why a run ended got easier in two releases of the Claude Agent SDK for TypeScript. Before version 0.2.75, an error result from the Claude Code subprocess produced the generic message "process exited with code 1"; that release replaced it with the actual error text. The reason that the model stopped generating had been exposed earlier, in version 0.2.31, when `SDKResultSuccess` and `SDKResultError` both received a field named `stop_reason`.